Picking out a Claude Code session from the command line does not have to mean supplying its id. As of version 2.1.290, a portion of the session's name is accepted where the id would go. Two commands received this name-based form in that release: the attach command, written `claude attach <name>`, and the logs command, written `claude logs <name>`.